`APITimeoutError` and its parent `APIConnectionError` are the Anthropic Python SDK's exceptions for connection-level trouble. The parent is raised when the SDK can't reach the Claude API, and the subclass is raised when a request times out. Catching `APIConnectionError` handles both situations. For more detail on the failure, inspect `__cause__`, which holds the underlying exception.

```python
import anthropic

client = anthropic.Anthropic()

try:
    client.messages.create(
        max_tokens=1024,
        messages=[{"role": "user", "content": "Hello, Claude"}],
        model="claude-opus-5-6",
    )
except anthropic.APIConnectionError as error:
    print(error.__cause__)
```